Deleting a Claude Platform user profile for a departing end customer takes two steps in a set order. A user profile is the record, with an ID starting with `uprof_`, that you create for each end customer and whose ID their requests carry. First, stop sending that ID on the customer's requests. Then call `DELETE /v1/user_profiles/{id}` to remove the profile.